`client.beta.organization.claude_tag.slack_channels.create()` takes a `slack` dictionary and a `settings` dictionary in the Python SDK, sets up the Slack channel, and returns the channel object. It is part of the Claude Tag API (beta, Claude Enterprise only), which manages Claude as a teammate in Slack.

```python
client = anthropic.Anthropic()

channel = client.beta.organization.claude_tag.slack_channels.create(
    slack={"workspace_id": "T01ABCD2EFG", "channel_id": "C05HJKL6MNP"},
    settings={"instructions": "Answer in the language of the question."},
)

print(channel.id)
```

Warning: if the channel is already set up, the request replaces the settings that it sends and keeps the others.